`@sha256:` digests pin the two tunnel-stack images, the proxy and `cloudflared`, in the Compose file of the MCP tunnels quickstart for Claude Platform (research preview):

```yaml
mcp-proxy:
  image: us-docker.pkg.dev/anthropic-public-registry/images/mcp-proxy@sha256:d243d30642d39857a0579e465cb3b9bf3ae7c1141e83143bb6856777a31467a5
cloudflared:
  image: cloudflare/cloudflared@sha256:0e56c13c7058fcef9c4f0e7d83372f82330548dbf8f8b366f3d8b506526d93b2
```

The third service is handled differently. `hello-mcp`, the sample MCP server, refers to its image by tag, `python:3.13-slim`, and starts with `sh -c "pip install --quiet mcp && python hello_server.py"`.